`budget_tokens`, used with `type: "enabled"` to configure manual thinking on the Claude API, was deprecated for Claude Opus 4.6 when that model launched on February 5, 2026. Anthropic recommended adaptive thinking for Opus 4.6 in its place:

```text
thinking: {type: "adaptive"}
```

For controlling how deeply new models think, the effort parameter took over the role that `budget_tokens` had held.